On a hotel's booking chat, an impatient guest taps Send twice in quick succession. The engineer who maintains the chat sees that the second request to Claude failed while the first was still running.

The chat relies on a Thread in the Claude Messages API, where each request continues from an earlier response named in `previous_message_id`. The second request received HTTP 400 with the error code `thread_continue_in_flight`, which means that another request is still continuing from the same `previous_message_id`.

There are two ways forward. The engineer can wait for the first request to complete and then continue from its response `id`. Or the full conversation can be replayed with this field in the request:

```
thread: {"type": "create"}
```